Same-domain redirect URIs are exempt from review on a live Sign in with Claude app (beta). The exemption covers a new URI that falls under the same proven domain as the app's homepage, or as a redirect URI that's already registered. A proven domain is one verified through a DNS TXT record in the Claude Console, and it includes subdomains. Two things must be on a proven domain for the addition: the new URI and the homepage.